**Case study: a sign-reading companion for travelers on Claude Sonnet 5.6**

A small team builds a phone app for people abroad. The traveler photographs a train notice or a shop sign, asks about it in their own language, and chats with a friendly guide. The team calls Claude Sonnet 5.6 (`claude-sonnet-5-6`) through the Claude API.

*Why Claude suits the product.* Two needs meet in this app: reading pictures and moving between languages. Current Claude models, Claude Sonnet 5.6 among them, excel at image processing and at multilingual tasks. They accept text and image input and return text, so a photo goes in and a written explanation comes back. The guide also has to feel like a person who knows the city. Claude Sonnet 5.6 gives engaging responses, which fit applications that need rich, human-like interactions.

*The length question.* A traveler standing on a platform wants a brief answer, while one relaxing in a hotel may enjoy a longer chat. The team handles the brief case with prompt engineering, meaning that they write the prompt so that it steers the model toward the length they want:

```
You help travelers understand signs in photos.
Translate the sign, then say in one or two short sentences
what the traveler should do. Offer more detail only if asked.
```

*Where the prompt gets tried.* Before changing any app code, the product manager opens the Claude Console at https://platform.claude.com/. It lets her craft prompts and test them directly in the browser, so she can draft several wordings of the length instruction, read the replies, and pass her preferred version to the engineers.